**Full permission set for Dreams**

*We're experienced with the agent and session permissions on Claude Models on Google Cloud (Anthropic managed). Does Dreams follow the usual create/get/list/update/delete pattern?*

Only partly. Dreams has five IAM permissions, with archive and cancel in place of update and delete:

```
POST /v1/dreams                      dreams.create
GET  /v1/dreams/{dream_id}           dreams.get
GET  /v1/dreams                      dreams.list
POST /v1/dreams/{dream_id}/archive   dreams.archive
POST /v1/dreams/{dream_id}/cancel    dreams.cancel
```

Among the predefined roles, creating, archiving and canceling a dream take `roles/claude.user` or `roles/claude.admin`. `roles/claude.viewer` gets the two `GET` routes. Dreams is a research preview feature, so you also have to request access to it.